**Q: I've worked with TRES rollups for a while, and I believe config mistakes like a bad `cutoffTime` get caught at creation, so the review skill doesn't need its own validation pass. Is that how it's set up?**

Yes. The tres-rollup-review skill in the TRES Finance plugin for Claude Code has no separate config-validation check. The rollup rule create mutation already enforces date order, an identifier on the wrong direction, mutually exclusive prefixes and bad `cutoffTime`, and it returns these as blocking `validationIssues`. The skill tells Claude not to re-validate them. It also treats a start date set to clear a locked period as a good use rather than something to flag, with the end date left open.